`percent`, a field of each `limits` entry in an LLM gateway's response to Claude Desktop's `GET /api/oauth/usage` request, is the share of that limit that the user has used, from 0 to 100. In the entry below, 42% of the 5-hour (`session`) limit is used. Spend limits are the exception: for an entry whose `kind` is `spend`, Claude Desktop takes the share from `utilization` in the `extra_usage` object instead.

```json
{"kind": "session", "percent": 42, "resets_at": "2027-01-05T15:00:00Z"}
```